mgdb, the metagenomic database plugin in the Claude marketplace, is not limited to matching a protein with its close known relatives. It can also search for distant relatives, and it offers two routes for that search: one based on the protein's sequence and another based on its structure. Both run against read-only data drawn from public sequence archives.